Two engineers at a used-textbook exchange disagree about who will look after the keys and tokens once Claude connects to their listings MCP server on Kubernetes. Neither wants the job.

The answer depends on which authentication path they pick for the Anthropic Helm chart for MCP tunnels on Claude Platform (research preview, access by request).

Programmatic access is the recommended path. It needs a Workload Identity Federation rule scoped to `workspace:manage_tunnels`. The chart's setup component then authenticates, fetches the tunnel token, generates a certificate authority (CA) and server certificate, registers the CA with Anthropic and stores everything in a Kubernetes Secret.

On the manual path, those chores fall to a person. The operator gets the tunnel token from the Claude Console, generates the CA and server certificate, registers the CA in the Console and supplies the credentials to the cluster as Secrets.